**Q: After a client call I'm left with a transcript and no time. What does Claude for Financial Advisors do with it?**

Run the `/post-meeting` skill from Anthropic's Claude for Financial Advisors plugin. It takes a meeting artifact or transcript and turns it into a CRM note, together with the action items and opportunities it heard in the conversation. Where a research piece is named, it includes that piece's link. The skill then shows you all of this in one batch for approval and writes only what you approve. It also offers to file the record.